"not traceable: the source holds no work order to sales order link" is how a skill in the claude-for-manufacturing plugin reports commitment impact when `production_work_orders.sales_order` is null; matching on part and customer to guess the link is not allowed. The consolidated dataset contract treats missing cost on that tab with similar care. An empty actual-cost column signals only that the figure is not on file, never that the cost was zero. Moving to the next rung for that line, and stating that it did so, is the job of `quote-build`.